The mode selector in the Code tab of the Claude desktop app is in the row under the prompt box. It switches the session's permission mode, which determines what Claude can do without asking first. If the prompt box's **+** menu shows **Permission mode**, switch modes there. When Auto is grayed out or missing, check three things against the auto mode availability requirements: the model, your Desktop version, and your organization's settings. Cowork isn't covered by this description, since it has its own permission modes.